If a plugin lives in a private repository on your organization's GitHub Enterprise host, your marketplace's `marketplace.json` can list it as a source, and organization sync on claude.ai can distribute it on a Team or Enterprise plan. The condition concerns the plugin's source repository: it needs the GitHub Enterprise App installed on it.